Only one phase of Anthropic's idea-to-production agent playbook stays open for as long as the agent is in service. Phases 1 through 4 each come to an end, but rolling out a signed-off agent and keeping it working continues until retirement. Anthropic's forward deployed engineers split that ongoing work into planning the rollout (step 12) and maintaining the agent (step 13), and together those two steps make up Phase 5, which the playbook names Sustain.